Before taking on a project for a savings lender, an independent risk consultant named Tobias wants to know whether one Claude add-on can cover interest rate shocks, deposits with no fixed end date and loans repaid early.

He checks Pyvar Alm, a plugin on the Claude marketplace whose `pyvar-alm` skill runs pyvar's 33 functions on the live pyvar.com API. According to its listing, the functions include duration gap, repricing gap, and simulation of NII (net interest income) and EVE (economic value of equity). The listing also names the six BCBS IRRBB shocks, meaning the Basel Committee's shocks for interest rate risk in the banking book, along with non-maturity deposit (NMD) models, prepayment models and FTP (funds transfer pricing).

Tobias matches his three needs to the listed items: the six shocks, the NMD models and the prepayment models. The listing's "Add to Claude" link adds the plugin.